**Questions and answers on the skills in Meta Ads Skills by PaidSync.ai**

*How many skills does the plugin include?*
Seven. Meta Ads Skills by PaidSync.ai, a Claude marketplace plugin for Facebook and Instagram ads, contains `meta-account-audit`, `meta-audience-overlap`, `meta-budget-bid-review`, `meta-campaign-build`, `meta-creative-fatigue`, `meta-lead-ads` and `meta-pixel-capi-check`.

*Which skill starts from a short brief?*
That is `meta-campaign-build`. According to PaidSync.ai's listing, it turns a brief into a plan for a complete Meta campaign, including the objective, the optimisation event, budget and bid strategy, ad sets with their audiences and placements, and ads with copy.

*Does another skill look at the optimisation event?*
Yes. The end-to-end audit in `meta-account-audit` checks whether each ad set can exit learning on its optimisation event. Attribution settings, campaign structure and budget split are also part of that audit.

*What handles instant forms?*
Meta lead ads, also called instant forms, belong to `meta-lead-ads`, which both reviews and builds them. It looks at cost per lead broken down by ad and by form, weighs form type and questions against lead quality, and examines how leads reach the CRM (customer relationship management system) and how quickly they get there.

*Which skill examines event tracking?*
A Meta pixel and Conversions API setup is the subject of `meta-pixel-capi-check`. Its checks include whether every key event is received, how browser counts compare with server counts, the deduplication keys, event match quality, and Meta's own fixes.